# scan-plugins: an overview

scan-plugins is a composite GitHub Action in the anthropics/claude-plugins-community repository, at `.github/actions/scan-plugins`. It runs a Claude-based policy and safety scan of the external plugin marketplace entries that have changed. Two companion actions sit beside it: validate-plugins and bump-plugin-shas.

The action has two layers. The first is the AI review, in which Claude gives a verdict on a plugin against a policy prompt. The second is a static pin check, which is deterministic and independent of the AI review. It classifies every MCP server declared in a target's `.mcp.json` and in the `mcpServers` field of its `plugin.json`. The classifier logic is in `lib/pin-check.sh`, and its golden vectors are in `test-pin-check.sh`.

The layers differ in what credentials they need. The action is bot-free, and the AI review needs only Anthropic API auth, which comes in one of two forms. One is an `ANTHROPIC_API_KEY` secret. The other is a set of Workload Identity Federation inputs, such as `anthropic-federation-rule-id`, which exchange the calling job's GitHub OIDC token for a short-lived access token so that no static key is involved. When neither is configured, the AI review skips gracefully, while the pin check, which needs no auth, still runs. A team can therefore add the workflow everywhere first and roll out auth incrementally.

By default scan-plugins does not block. Its findings appear as `::warning` annotations and in a step-summary table. A repository that wants enforcement sets `fail-on-findings: true`, and the job then fails both on policy failures and on entries that could not be reviewed.